**My mobile app has received the Sign in with Claude callback. Does the token exchange happen on the phone or on my server?**

Your client type decides. Three steps remain in Sign in with Claude (beta): exchanging the code for an ID token, validating that token, and creating or linking the account. A public client, which has no client assertion (the short-lived JWT that authenticates an app), performs all three in the app.

A confidential client hands them to its back end. The app sends four things: the code, the code verifier, `nonce`, and the redirect URI. When the back end finishes, it puts your session in the response body. It shouldn't set the session as a cookie.